**I submitted a batch with the wrong prompt. How do I stop it through the Claude API?**

Send a POST request to the cancel endpoint of the Message Batches API:

```
POST /v1/messages/batches/{message_batch_id}/cancel
```

The only path parameter is `message_batch_id`, a string holding the ID of the Message Batch you want to stop. Batch IDs look like `msgbatch_013Zva2CMHLNnXjNJJKqJ2EF`, so a complete path would be `/v1/messages/batches/msgbatch_013Zva2CMHLNnXjNJJKqJ2EF/cancel`. The call works as long as the batch has not finished processing. Keep in mind that requests already running and not interruptible may still complete, so some of the prompts you regret may be processed anyway.